**A demo file that looks like real research**

A developer trying out a tutorial on question answering over deal documents opens the sample folder and finds what reads like a broker's note on a buyout. She wonders whether she can cite it in a talk about the deal.

She should not treat it as real research. The file is `managed-agents/knowledge-wiki/example_data/analyst_note_synthetic.md` in the anthropics/claude-quickstarts repository on GitHub, and its first heading reads "[SYNTHETIC DOCUMENT — created for this demo, not a real research note]". It is example data for the knowledge wiki quickstart, which reads a corpus once into markdown pages in a Claude Managed Agents memory store and answers from them; its worked example is M&A due diligence. The note is written as a flash note from a made-up firm, "Example Capital Research", dated May 14, 2024, on Permira's offer for Squarespace (SQSP).